A logistics team is moving its invoice-reconciliation agent from the Messages API to Claude Managed Agents. The organization has a legacy zero data retention (Legacy ZDR) arrangement. The developer finds the features she uses marked "Yes" in the platform features eligibility table and expects those ratings to follow the agent over.

They don't carry over. The table lists features that relate to both the Messages API and Claude Managed Agents, but its ratings give each feature's eligibility in the Messages API.

In Claude Managed Agents, no feature is eligible for Legacy ZDR or HIPAA readiness, with one exception: self-hosted Managed Agents under Legacy ZDR. That exception doesn't extend to HIPAA readiness. To stay within Legacy ZDR, she can keep eligible features on the Messages API or look at self-hosting, starting with the Claude Managed Agents row in the Managed Agents features table.